**Q: What goes in `tools` for a web-research subagent versus one that reads files?**

In the Claude Cookbook multiagent recipe for Claude Managed Agents (beta, `managed-agents-2026-04-01`), both kinds of specialist use the toolset type `agent_toolset_20260401`. They differ in whether a `configs` list is present. The web-research subagent, `prospect_researcher`, names two web tools:

```python
tools=[
    {
        "type": "agent_toolset_20260401",
        "configs": [{"name": "web_search"}, {"name": "web_fetch"}],
    }
]
```

The two file-reading subagents, `case_study_picker` and `pricing_modeler`, pass the toolset with no `configs`:

```python
tools=[{"type": "agent_toolset_20260401"}]
```

Either list is the `tools` argument of `client.beta.agents.create` in the Anthropic Python SDK, passed along with the agent's name, description, model, system prompt and `betas`.